**We deploy across every cloud that offers Claude. Which models can skip thinking no matter where they're hosted?**

Six models are listed for turning off thinking through the Messages API on every supported platform, including Amazon Bedrock and Microsoft Foundry (hosted on Azure), which have the shortest lists. Claude Opus 4.8, Claude Sonnet 5 and Claude Haiku 4.5 are available everywhere. Claude Opus 5, Claude Haiku 5.5 and Claude Sonnet 5.5 are too, but only at `high` effort or lower. Among those three, Opus 5 and Haiku 5.5 take `thinking.type` `"disabled"`, while Sonnet 5.5 takes `"between_tools"`. To confirm which value a given model accepts, read `capabilities.thinking.types` from the Models API, since an unsupported value returns a 400 error.